Under `auto`, one of the permission policies in Claude Managed Agents (beta), the server makes the decision about a tool call. It can allow the call, deny it, or ask you. Use `auto` for most tools. On Anthropic-hosted Claude Managed Agents, the checks that it performs aren't billed. Because `auto` can run a call without approval, choose `always_ask` instead in cases where a person must approve each call.